**Q: I want a test set for the agent I made with Atlan's Analytics Agent plugin, but I'd rather not write it by hand. Is there help for that, and how big is the set?**

The plugin's `eval-generation` skill writes it. It produces an eval set for testing your agent, made up of 20 questions that your team already asks, each paired with a known answer. The set can be kept locally or saved to Atlan Trident. According to Atlan's Claude marketplace listing, the skill is used when someone asks to build evals. Scoring is handled separately: the plugin's `accuracy-check` skill tests the agent on an eval set, scores it and explains each wrong answer.